A developer named Tobias runs a Model Context Protocol (MCP) server for his company's style guides. He wants clients to stop asking for the same lists and documents over and over, and he needs to know which responses can carry a caching hint.

MCP proposal SEP-2549 (created 2026-04-09, status Final) answers this by adding two fields to result objects. `ttlMs` says how many milliseconds a response stays fresh, and `cacheScope` says who may cache it. The fields apply to the results of five methods:

- `tools/list`
- `prompts/list`
- `resources/list`
- `resources/read`
- `resources/templates/list`

Although the proposal is titled "TTL for List Results", `resources/read` is covered too, so Tobias can put both fields on the style-guide contents as well as on his lists. SEP-2549 is a historical record, so he should confirm the requirements in the current MCP specification and changelog.